**Personal and service account keys: the benefit for admins**

Personal keys act as a user, and service account keys act as a service account. When the Claude Console added both on August 27, 2026, organization admins gained an easier way to track usage for each account and to ensure that key usage is legitimate. Workspace API keys were not removed by the change. They remained supported, as a legacy option.